# Test plan for a service that converts MCP data for the Claude API

**System under test.** A Python service runs its own Model Context Protocol (MCP) client and uses the Anthropic SDK's client-side MCP helpers, which convert MCP types into Claude API types. They come with the `anthropic[mcp]` extra, which needs Python 3.10 or later. Below, `client` is an `AsyncAnthropic()` instance and `mcp_client` is an initialized MCP `ClientSession`.

**Case 1: a prompt reaches the model.** `mcp_message` accepts a single MCP prompt message, so the test checks that it is applied to each item in `prompt.messages`.

```python
from anthropic.lib.tools.mcp import mcp_message, mcp_resource_to_file

prompt = await mcp_client.get_prompt(name="my-prompt")
response = await client.beta.messages.create(
    model="claude-opus-5-6",
    max_tokens=1024,
    messages=[mcp_message(message) for message in prompt.messages],
)
```

**Case 2: a resource becomes an uploaded file.** `mcp_resource_to_file` yields a file object for upload, not a content block. The test asserts that `uploaded.id` holds an ID.

```python
file_resource = await mcp_client.read_resource(uri="file:///path/to/data.json")
uploaded = await client.files.upload(file=mcp_resource_to_file(file_resource))
print(uploaded.id)
```

**Case 3: unsupported input.** Conversion fails when the Claude API doesn't support an MCP value. Prepare a fixture for each kind that can cause this: an unsupported content type, an unsupported MIME type, and a resource link. The service should resolve resource links with its MCP client before converting, so add a test confirming that step comes first.

**Error to expect, by SDK.** Teams that share these fixtures across languages need different assertions:

| SDK | Error | Delivery |
| --- | --- | --- |
| Python, TypeScript, PHP, Ruby | `UnsupportedMCPValueError` | thrown |
| Java, C# | `AnthropicInvalidDataException` | thrown |
| Go | `UnsupportedValueError` | returned as an error |